**Our Go handler for Claude Managed Agents got a `workflow_run.error` whose `WorkflowRunID` was an empty string. What happened, and how does this event relate to the run ending?**

An empty ID means that no run was created. In Claude Managed Agents (beta) sessions with dynamic workflows on, `workflow_run.error` covers two cases: an error of a workflow run, and a start that the server refused. With no run, `workflow_run_id` is `null`, which appears as `""` in Go, `None` in Python, `nil` in Ruby and `Optional.empty()` in Java.

Read `error` (`Error` in C# and Go) for the problem. When a run ends in error, it gets `workflow_run.error`, with the same error, before its `workflow_run.status_ended`, so expect them in that order.